Tool and resource misuse is a threat category in Anthropic's guide "Zero Trust for AI Agents." It covers AI agents with tool access being manipulated into using those tools maliciously, even within their authorized privileges. According to the guide, traditional access controls can't prevent this attack, because the agent operates within the permissions it was granted.